Claude 5.5 marks a dividing line for some causes of structured outputs problems on the Claude API: on that version and earlier models, certain causes differ from those on later models. One example involves enums, the fixed lists of values that a JSON schema permits for a property, where values come with different capitalization.